**A JSON download with fewer events than expected**

If a JSON download or copy from a Claude Managed Agents session holds only some of the events, a filter was probably active, since exports follow it. That filter matches text, tool name, event type or event ID, and Enter moves from one match to the next. The box is called **Filter events**. It sits on the Console session viewer's transcript, where Developers and Admins, the only roles with access, see thinking, streaming text and tool calls with inputs and results grouped by model request.